**Someone on my team mentioned "the Claude API skill." I'm new here. What is it, and do I need to install it to use it in Claude Code?**

No installation is needed there, because Claude Code comes with it bundled. The Claude API skill is an open-source Agent Skill, meaning a package of instructions and resources that Claude uses automatically when relevant. Anthropic publishes it to give Claude up-to-date API reference material, SDK documentation, and best practices for eight programming languages.

You can also install it from Anthropic's skills repository at https://github.com/anthropics/skills. Don't confuse it with the pre-built document Skills for PowerPoint, Excel, Word, and PDF, which form a separate set that Claude Code does not offer.